Where does the title of a stage come from? An architecture firm's developer asks this while building a progress panel for an agent that checks hundreds of drawing sheets. She inspected the message sent when a stage begins and found only two ids.

The agent uses dynamic workflows in Claude Managed Agents (beta), where a workflow run can declare stages called phases. The `workflow_run.phase_started` event holds `workflow_run_id` and `workflow_run_phase_id`, with no name. Names arrive earlier, in the `phases` list on `workflow_run.created`, where each declared phase has an `id`, a `name` and a `description`. The panel should save that list as soon as the run is created, as in this Python handler:

```python
phases_by_run = {}

def on_run_created(event: dict):
    phases_by_run[event["workflow_run_id"]] = {
        p["id"]: p for p in event["phases"]
    }
```

The list can be empty. When a phase starts, the panel finds its name by `workflow_run_phase_id` and shows the id if nothing matches.